Claude Opus 4.7 is an older, highly autonomous Opus with a 1M context window. Its strengths are long-horizon agentic work, knowledge work, vision and memory. On the Claude API it supports adaptive thinking only: `budget_tokens`, the manual thinking budget, is removed, and so are sampling parameters. Claude Opus 4.8 follows the same rules, with adaptive thinking as its only thinking mode and both `budget_tokens` and sampling parameters gone.